In a spreadsheet kept by a screenplay-feedback service, every script length has a token figure measured on Claude Haiku 4.5. Planning the move to Claude Haiku 5.5, the founder intends to keep those figures and paste in new prices.

That would give wrong totals. For identical text, Claude Haiku 5.5 reports higher numbers in `usage` fields and in token counting results, approximately 30 percent more than Claude Haiku 4.5, with the exact increase depending on content. Because it varies, the old counts shouldn't be reused. The scripts need counting again with the new model ID:

```json
{ "model": "claude-haiku-5-5" }
```

Cost estimates are then rebuilt from two new inputs: the fresh counts and Claude Haiku 5.5's own prices. Those prices are higher for long prompts, which matters to a service that sends whole screenplays in one request.